**We have a Claude Tag Bundle holding credentials for a system that only the infra team should touch. Does attaching it workspace-wide limit it to them somehow?**

No, a workspace attachment widens the reach. A Bundle (a named set of access such as credentials, connectors, and repositories) that's attached to a Slack workspace also applies in that workspace's channels, both public and private. The members of a channel can use that channel's Bundles through Claude, so people in public channels could put that access to work.

Attach a sensitive Bundle only to private channels, such as the infra team's own. The same caution holds for a direct attachment to a public channel. You can make these attachments through the Claude Tag API, a beta available only to Claude Enterprise organizations.